Discovering instances, locales, containers and sitemaps is one part of the Agility authoring and publishing workflow, and several tools match it by name: `get_available_instances`, `get_locales`, `get_containers`, `get_sitemap` and `get_sitemaps`. Related lookups go by the names `get_page`, `get_page_models` and `get_current_user`. All eight appear in the tool list that the Claude marketplace shows for the Agility CMS MCP server.